**Column types for an attestation table**

*I'm creating a warehouse table for `org_security_control_attestation_updated`. What columns, and is anything a number or boolean?*

Start with the standard fields of the Compliance API's Activity object, such as `id`, `type`, `created_at`, `organization_id`, `organization_uuid`, and `actor`. This activity type, which records changes to attestations on the Security posture page, then adds five fields, and all five are strings:

- `control`: the identifier of the security control.
- `action`: what changed.
- `status`: the attestation's value.
- `previous_status`: the value before this change.
- `review_date`: the attestation's end date, as an ISO 8601 date.

Make the `status`, `previous_status`, and `review_date` columns nullable, because each of those fields can be absent from an activity.